Too many warnings reach Fatima's operations team at a regional bank, and some jobs seem to have none at all. She wants to review the rules behind those warnings in Dagster+, change a few, and remove the ones nobody needs.

Those rules are alert policies, and the Dagster+ MCP plugin for Claude has seven tools for them:

```
create_or_update_alert_policy
delete_alert_policy
get_alert_policy
get_alert_policies_as_document
get_alert_policies_for_job
get_alert_policy_notifications
list_alert_policies
```

Five of the tools retrieve information: `list_alert_policies` and the four whose names begin with `get_`. The remaining two make changes. Creating and updating share a single tool, `create_or_update_alert_policy`, while removal has its own, `delete_alert_policy`. Creating alert policies directly from the conversation is one of the actions that the plugin's Claude marketplace listing names, so Fatima can do the review and the edits in one chat.